Letting Claude open and save Gmail attachments takes a step on the Google side as well as the setup in Claude Desktop. An organization that runs Claude Desktop on third-party inference, at version 19.56994.0 or later, first has Google's Gmail MCP server configured as a managed server. For attachment downloads through that server, an administrator also goes to the organization's Google Cloud project and turns on the Gmail API.